Section 5, Original Creation, of the Anthropic SDK for Rust's Individual Contributor License Agreement v2.2 contains two representations. First, each Contribution is the Contributor's original creation, with section 7 covering submissions made on behalf of others. Second, submissions include complete details of any third-party license or other restriction, such as related patents and trademarks, that is associated with any part of the Contributions and of which the Contributor is personally aware.